Knowing which installs depend on the same certificate authority (CA) is the first need when you take one cluster or host out of a Claude Enterprise MCP tunnel. No install is left out of the survey: stopped ones count, and so do installs living on the same cluster or host. Address each by its own name and cluster context if it runs on Helm, or its deployment directory if it runs on Docker Compose, then print and write down its CA fingerprint.